An iteration of type `compaction` in `usage.iterations` marks a Claude Messages API request on which threshold compaction (beta `compact-2026-01-12`, summarization at a token trigger) generated a fresh summary. It is absent otherwise. A later request that merely sends back an earlier `compaction` block re-applies that summary with no additional compaction cost, and on such a request the top-level `usage.input_tokens` and `usage.output_tokens` stay accurate.